When `@file` mentions in Claude Code aren't finding files, or the Search tool misses files you expect it to find, check `ripgrep` first. Claude Code includes its own copy of that program, and the included binary may not run on your system. This is a possible cause rather than a certain one. You can work around it by installing `ripgrep` from your platform's package manager and setting `USE_BUILTIN_RIPGREP` to `0`.